Customers finishing approval for Linked billing (in beta on the Claude API) do not get a success screen on `auth.claude.com`. What they see next is the developer's own app, since the browser returns there directly. Product teams planning the page that customers land on should account for this. The click that triggers the return is **Link and authorize**, on the final approval screen.